**How Claude Approvals is billed**

Claude Approvals, the GitHub pull request check that reports who still has to approve, bills the organization's usage credits for the model runs that a policy starts. Observe mode is billed as well. Billing can start, and it continues, while usage credits are turned off. To keep any policy file from starting billing, an Owner or a Claude Ship admin can turn off Approvals for the whole organization.